**Q: We want a Claude Managed Agents session to review about 200 documents. Can't the coordinator just hand each one to a roster worker at the same time?**

Not all at once. A Managed Agents (beta) session holds 25 child threads at a time, and every roster agent (an entry in `subagents.predefined_agents`) works in its own thread. With 200 pieces, a roster would have to work through them in batches.

Any task with more pieces than those 25 threads can hold calls for a dynamic workflow run, in which the agent writes a program that runs many agents in phases and combines their results. Enable it with `multiagent={"type": "multiagent_20261001", "workflows": {"type": "enabled"}}`, and tell the agent in its `system` prompt when to start a run. The `multiagent_20261001` type isn't accepted on Amazon Bedrock.